**Am I right that RIA Sign signatures are built around Brazilian law?**

Yes. According to the RIA Sign listing in the Claude marketplace, its signatures follow Brazilian law, and two instruments are named: Lei 14.063/2020 and MP 2.200-2/2001. The listing says the signatures are made at the simple or advanced level. This is the listing's own statement about the plugin, which sends documents for electronic signature over WhatsApp. It adds that each completed document carries a certificate page with an audit trail, an RFC 3161 timestamp, a server signature, and a public verification link.